# Decision guide: which activity type answers the question?

The Compliance API endpoint `GET /v1/compliance/activities` filters by type through `activity_types[]`. Three types with short records answer narrow questions about domain claims and Inference hooks. A domain claim is a capture claim over the personal accounts on verified domains, and it has a migration deadline. Inference hooks send requests to an organization's endpoint for a verdict.

| Question | Type to filter on |
|---|---|
| Was a pending domain claim called off? | `domain_claim_cancelled` |
| Did a pending claim's deadline move? | `domain_claim_deadline_updated` |
| Was an Inference hooks signing secret created or replaced? | `inference_hooks_signing_secret_generated` |

**Choose `domain_claim_cancelled`** (object DomainClaimCancelled) to confirm that a claim ended before taking effect. After such a cancellation, the personal accounts on the claimed domains are no longer due to be migrated or deactivated at the deadline. The `domain_claim_id` field, with values like `"dclm_01Ab..."`, names the claim.

**Choose `domain_claim_deadline_updated`** (object DomainClaimDeadlineUpdated) when the date of a pending claim differs from what was expected. The deadline can move in either direction, later or earlier, and this activity records moves made by Anthropic staff or an automated process. Its `action` is `"extended"`, `"shortened"` or `"unspecified"`, and `previous_deadline_at` and `deadline_at` give the dates before and after.

**Choose `inference_hooks_signing_secret_generated`** (object InferenceHooksSigningSecretGenerated) for the request signing secret of the organization's Inference hooks configuration. One type covers first creation and replacement, and the boolean `rotated` separates them: false for the organization's first secret, true when an existing secret was replaced. A replacement invalidates the earlier secret at once.

To follow a claim's fate, request both domain types together and match records on `domain_claim_id`.